**The `type` field of `BetaOrganizationRateLimitValue`**

In the Claude API's beta organization reference, `type` is the string field of the `BetaOrganizationRateLimitValue` object that names the limiter type. The documentation gives two example values for it:

- `requests_per_minute`
- `input_tokens_per_minute_cache_aware`

These two strings are introduced with "for example", so they illustrate the field and are not presented as a complete list of limiter types. The object's other field, `value`, is a number holding the configured limit for whichever limiter `type` names.